**The Creation workflow and Editing workflow for .docx files**

"Creation workflow" and "Editing workflow" are the two branches of an example document-modification Agent Skill on Claude Platform. The first handles new .docx files with the docx-js library. The second handles existing files by working on their XML, with a validation after every change.

```markdown
2. Creation workflow:
   - Use docx-js library
   - Build document from scratch
   - Export to .docx format

3. Editing workflow:
   - Unpack existing document
   - Modify XML directly
   - Validate after each change
   - Repack when complete
```

An earlier step determines the modification type and sends Claude to one branch.